**Questions and Answers on Oversight in Anthropic's Retail AI Guide**

*Where does Anthropic's Enterprise AI Transformation Guide for Retail say to begin?*
Step 1, "Lay the foundation," places proactive organizational groundwork at the start of enterprise-wide AI transformation. It covers alignment among merchandising, marketing, operations and technology teams, and governance frameworks for brand standards and customer data privacy.

*Who oversees the effort?*
A steering committee representing critical business functions and decision-making authority. Legal or compliance leaders establish governance frameworks, and finance representatives manage budgets and track return on investment. Technology executives bring a grasp of implementation requirements, functional leaders understand operational realities, and the CEO or another C-suite sponsor removes organizational obstacles.

*What must the governance framework cover?*
The guide names customer data privacy (including regulations such as GDPR and CCPA/CPRA), brand safety, accessibility and advertising standards. Governance has to address privacy regulations and consumer protection standards while still enabling rapid experimentation. Requirements specific to a retailer's markets and jurisdictions should be defined with the legal team, and audit trails should show consent status when experiences are personalized.

*How should leaders answer skeptical employees?*
The guide recommends acknowledging earlier technology disappointments and measuring real impact on sales and customer experience, not just technical metrics. It calls for clear mechanisms through which employees can give feedback and influence implementation. It also recommends emphasizing that AI enhances human creativity in merchandising and marketing rather than replacing it.

*What happens to an AI application that underperforms?*
Retailers are advised to commit to sunsetting, or retiring, applications that don't deliver on their value proposition.

*What does Anthropic say about its own governance?*
Anthropic describes AI governance as core to its DNA and states that it was one of the first AI companies to achieve ISO 42001 certification for responsible AI.